**Two code paths for mismatched thinking**

An application that switches between Claude models can see the same mistake, such as rewording an earlier message beneath existing thinking blocks, end in two ways: the API rejects one request with a 400 error and lets another through. The difference comes from the model, since models with preserved thinking don't all react alike. Claude Haiku 5.5, for example, can produce either result when no behavior is chosen with `prefix_mismatch_behavior`. The safe design handles the 400 case and the no-error case alike. Both are results of failing Claude Platform's prefix check.